**I've been reading about the Apollo plugin for Claude, and my understanding is that it ships with a few ready-made workflows, so I don't have to string Apollo API calls together myself. Have I got that right?**

Yes. The Apollo plugin for Claude Code and Cowork comes with 3 pre-built skills, and they chain multiple Apollo APIs into complete sales workflows. The first skill handles contact enrichment, the second does prospecting driven by your ideal customer profile (ICP), and the third finds, enriches and loads contacts into an outreach sequence in one shot. According to the plugin's marketplace listing, these workflows run with "no manual steps, no tab switching."